A consultancy serves three clients who reach Claude in three ways: one directly, one through AWS and one through Google Cloud. Mei, who writes the shared tooling, has started a lookup table of version and beta header values per cloud for the call that fetches vaults.

For this call the table would have three identical rows. Anthropic's example requests for the beta List Vaults endpoint, `GET /v1/vaults`, send the same pair of headers on the Claude API, on Claude Platform on AWS and on Google Cloud (Anthropic managed):

```bash
-H 'anthropic-version: 2026-10-21' \
-H 'anthropic-beta: managed-agents-2026-04-01'
```

Mei can define these two values once as constants. What differs among the three examples is the URL, the way the request is authenticated and, on AWS, an added `anthropic-workspace-id` header, so those belong in her per-platform settings.